# How to narrow a `/portfolio-status` rollup

`/portfolio-status` is the skill in the litigation-legal plugin (from Anthropic's claude-for-legal repository) that summarizes an in-house counsel's litigation matters. These steps show how to get the view you want.

**1. Know what it reads.** Matter data comes from `~/.claude/plugins/config/claude-for-legal/litigation-legal/matters/_log.yaml`, the skill's source of truth. The risk calibration in `~/.claude/plugins/config/claude-for-legal/litigation-legal/CLAUDE.md` is loaded too, so that the risk and materiality fields are read correctly.

**2. Start with no flags.** The default view is active matters only, leaving out anything marked `status: closed`. In the risk table, Critical and High matters are named by slug (the matter's short identifier), while Medium and Low appear as counts. Upcoming deadlines fall into three windows: 14 days, 15–30 days and 31–60 days. Deadlines already missed are flagged separately.

**3. Add a flag to change the scope.**

| Flag | Effect |
|---|---|
| `--all` | Includes closed matters |
| `--risk=high` | Filters by risk band; `critical`, `medium` and `low` also work |
| `--stale` | Keeps only matters whose `last_updated` is over 30 days old |
| `--type=employment` | Filters by matter type |
| `--owner=[name]` | Filters by business, HR or comms owner |

To see which matters sit behind the Medium count, expand that row:

```
/portfolio-status --risk=medium
```

**4. Use the dashboard for a large docket.** The skill instructs Claude to offer a dashboard once the portfolio exceeds about 10 matters, or whenever you ask for one. The offer covers counts by risk tier, a timeline of upcoming deadlines, and a sortable matter ledger showing status, conflicts check and last-touched date.